The roadmap for an orchard cooperative's internal Claude dashboard has two phases: event history this month, a roles page next quarter. The developer plans to request a minimal credential now and widen it when phase two arrives.

Widening isn't possible with a Compliance Access Key (`sk-ant-api01-...`), the key type created in claude.ai for the Claude Platform Compliance API. Its scopes, the permissions that decide which endpoints accept it, are set at creation and can't change afterward. Adding one means creating a new key and switching the integration over.

So the choice belongs at the start. Event history comes from `GET /v1/compliance/activities` and takes `read:compliance_activities`. The roles page takes `read:compliance_org_data`. Selecting both on day one lets a single key serve both phases. Selecting only the first leads to a 403 `permission_error` on the roles endpoint later, and a second key to fix it.